A session-scoped file listing is a Files API `files.list` request filtered by `scope_id`, where the value is the ID of a session in Claude Managed Agents (beta). This request requires the beta header `managed-agents-2026-04-01`. The requirement is an exception: the Files API on Claude Platform is out of beta and otherwise needs no beta header. The header involved is the Managed Agents one, and the old Files API header `files-api-2025-04-14` is a different value with a different role.